**What happens when `tunnel.id` is blank? I don't have a `tnl_...` ID yet.**

You don't need one if you use programmatic access. With `tunnel.id` empty, the setup component of the Anthropic Helm chart for MCP tunnels (research preview on Claude Platform) creates the tunnel during install and saves its ID and domain in the `mcp-tunnel` Secret. It lands in the workspace your federation rule targets: the organization's default workspace, unless you set `api.wif.workspaceId`.

```yaml
api:
  wif:
    federationRuleId: "fdrl_..."
    organizationId: "00000000-0000-0000-0000-000000000000"
    workspaceId: "wrkspc_..."   # only for a non-default workspace
tunnel:
  id: ""
```

For a non-default workspace, the rule's service account must also be a member of it, since the Tunnels API authorizes against those memberships.